Not every tool in the Claude API takes `input_examples`, the optional array of sample inputs that shows Claude how a tool is called. User-defined tools, which have their own `name`, `description` and `input_schema`, accept it. Among Anthropic-schema client tools, which are declared by a date-versioned `type`, only some do. The `input_examples` row of the tool definition properties table in the Claude tool reference lists which kinds of tools support the field.